The Evaluation tool for prompts helps in three ways, as described in the evaluation of the Claude Cookbook guide "Retrieval augmented generation" (July 2, 2024). It helps identify edge cases where a prompt might not work well, it lets individual results be rated, and it supports reviewing results across test cases for consistency. Its goal is refined prompts and more robust applications.